`workspaces.update`, called on `client.beta.organization` in the Python SDK, is how the Claude Admin API attaches a customer-managed encryption key (CMEK) external key to a workspace. The workspace ID comes first, and the key's `ekey_...` ID is passed as `external_key_id`. The `external_keys` accessor, which offers `create` and `validate`, does not perform the attachment.

```python
client.beta.organization.workspaces.update(
    "<workspace-id>", external_key_id="ekey_..."
)
```